**Q: Building a Zoom meeting bot. Where do I start?**

Start with RTMS. The choose-zoom-approach skill in the partner-built Zoom plugin for Claude, in Anthropic's knowledge-work-plugins repository, recommends RTMS as the Zoom integration option for real-time media extraction or meeting bots. It adds the Meeting SDK when needed.

The words "when needed" are a condition: the Meeting SDK, which the skill otherwise assigns to embedding Zoom meetings into an app, is not listed as automatic for every bot. That fits the skill's general rule of picking the smallest correct Zoom surface and layering in only the supporting pieces that are actually required.